# Planning Scenarios: Does This Agent Skills Setup Qualify?

Each scenario proposes a way to use Agent Skills, the folders of instructions, scripts, and resources that extend Claude through the Messages API and its code execution tool.

**Scenario 1: a team whose credentials are for Claude Platform on AWS.** This qualifies. Credentials may be for the Claude API or for a cloud platform offering Skills, and the feature is stable on the Claude API, Claude Platform on AWS, Claude Models on Google Cloud (Anthropic managed), and Microsoft Foundry.

**Scenario 2: a Microsoft Foundry script that fetches the content of each Skill version.** This does not qualify. Foundry lacks support for `GET /v1/skills/{skill_id}/versions/{version}/content`, the skill version download endpoint. Separately, Skills on Foundry are limited to Hosted on Anthropic deployments.

**Scenario 3: a router that picks among Sonnet and Haiku models.** It qualifies if it draws from claude-sonnet-5-6, claude-sonnet-5-5, claude-sonnet-5, claude-sonnet-4-6, claude-haiku-5-5, and claude-haiku-4-5-20251001.

**Scenario 4: a service standardized on Opus.** Seven IDs are supported: claude-opus-5-6, claude-opus-5-5, claude-opus-5, claude-opus-4-8, claude-opus-4-7, claude-opus-4-6, and claude-opus-4-5-20251101.

**Scenario 5: an evaluation of Fable against Mythos.** The supported Fable models are claude-fable-5-2, claude-fable-5-1, and claude-fable-5. On the Mythos side they are claude-mythos-5-2, claude-mythos-5-1, claude-mythos-5, and claude-mythos-preview.

**Scenario 6: a feature table that marks Agent Skills as eligible for zero data retention (ZDR).** The entry is wrong and should read "not eligible." Skill data falls under the standard retention policy.